**Q: So if I use the Champion Kit plugin, Claude will send the invites and notes out to my team for me, right?**

No. The instructions of the Champion Kit plugin for Claude Code say never to send a message to anyone. Notes and invites come out as drafts, which you edit and send yourself.

There is one exception: the calendar event for office hours, which `/champion-kit:office-hours` sets up. That event is created under three conditions. It is made only with your own calendar connector, only after you approve the exact event, and only with the people you name.